When the host ends in `services.ai.azure.com`, the curl command for fetching a Claude skill version's zip archive sends its key in a header named `api-key`:

```bash
curl https://$ANTHROPIC_FOUNDRY_RESOURCE.services.ai.azure.com/anthropic/v1/skills/$SKILL_ID/versions/$VERSION/content \
    -H 'anthropic-version: 2026-10-21' \
    -H "api-key: $ANTHROPIC_FOUNDRY_API_KEY"
```

`ANTHROPIC_FOUNDRY_RESOURCE` supplies the first part of the hostname and `ANTHROPIC_FOUNDRY_API_KEY` the credential. That combination is how Download Skill Version Content, a beta endpoint, is called on Microsoft Foundry.